**Recognizing `acen_` and `acco_` IDs and a null course title**

A value beginning with `acen_` points to a Claude Academy enrollment, while one beginning with `acco_` points to a course. They appear in the `id` and `course_id` fields respectively. A null title signals that the organization is no longer offered the course; otherwise `course_title` holds the title the course has now, in English. All three fields belong to the `BetaAcademyEnrollment` object from `GET /v1/organizations/academy/enrollments` (List Academy Enrollments), a beta Claude API endpoint. Claude Enterprise organizations can call it unless HIPAA readiness is enabled, and Claude Platform (Claude Console) organizations cannot.